**Q: My nf-core job exited with 137. That means it ran out of memory, right?**

Right. The troubleshooting reference of the nextflow-development skill, part of the bio-research plugin in Anthropic's knowledge-work-plugins repository, lists exit code 137 as out of memory, citing the nf-core docs. Code 143 has the same cause and the same fix: raise the memory limit to 32 GB, or to 64 GB for whole-genome sequencing (WGS).

```bash
--max_memory '32.GB'
--max_memory '64.GB'
```

The first line is the general setting and the second is the one for WGS. Four other codes, 104, 134, 139 and 247, also indicate out of memory. For those the reference says to increase `--max_memory` and gives no specific value.